A game studio's localization pipeline sends Claude a large glossary with every batch of dialogue, and the batches have started missing the prompt cache. The pipeline runs on Claude Models on Google Cloud (Anthropic managed). Its owner wonders whether to build a small copy against the Claude API just to investigate.

That detour is unnecessary. Cache diagnostics, which compares consecutive requests and identifies where the prompt prefix diverged, is available as a stable feature on two platforms: the Claude API and Claude Models on Google Cloud (Anthropic managed).

The owner can investigate in place, provided the pipeline uses a supported model such as `claude-opus-5-6` or `claude-sonnet-5-6`. Each request includes the `diagnostics` object, with `previous_message_id` set to `null` at first and then to the previous response's `id`. The response describes the first divergence in the model, system prompt, tools, or message history.